Why would a Claude Enterprise MCP tunnel's connect token near its end with nothing flagged in claude.ai? If another install of the stack holds a token that lasts longer, nothing is shown, and the same goes for certificate authorities (CAs). A server certificate close to expiry is never flagged at all. These are gaps in the tunnel page's expiry warning, which fires only when the last valid connect token or CA is 30 days from expiring, too late if you use **Your own CA**.